Finding a customer, job, quote, estimate or invoice in Jobber, Housecall Pro, ServiceTitan or JobNimbus, and then adding a note or updating a status, is something a Claude marketplace plugin does by way of Zapier. Coverage extends to further tools as well, with ServiceM8, Workiz and AccuLynx among those named. Within the Zapier for Home Services plugin, the component for this work is `job-lookup`.